The tear-sheet skill in the partner-built S&P Global plugin (Anthropic's anthropics/financial-services repository) forbids left-border accents on any bullet section. Its stated reason is that left-border styling renders inconsistently in docx-js, the library used to build the Word document, and creates visual artifacts. Signature sections are distinguished through indentation and differences in text size instead.